Three kinds of move can take a legacy system forward: staying on the same technology but upgrading to a newer version, rewriting the code in a different technology, or rebuilding it on a new architecture. All three are covered, in any programming language, by Anthropic's Code Modernization plugin for Claude Code. That breadth is the claim of the plugin's own README.